A podcast network has an agent turn each episode's transcript into a show-notes file with timestamps, guest links and a summary. Long episodes seem to need more than a few passes, and the developer wants to allow extra attempts.

With Claude Managed Agents, a session that receives a `user.define_outcome` event runs this cycle by itself: the harness grades every iteration against the developer's rubric, and the agent revises until the work passes. The optional `max_iterations` field sets the number of iterations. Leaving it out gives the default of 3, and the maximum is 20. In TypeScript, eight iterations look like this:

```typescript
await client.beta.sessions.events.send(session.id, {
  events: [
    {
      type: "user.define_outcome",
      description: "Write the episode's show notes as notes.md",
      rubric: { type: "text", content: "- Every guest has a link\n- Every topic has a timestamp" },
      max_iterations: 8,
    },
  ],
});
```